**On Windows, will `${CLAUDE_PLUGIN_ROOT}` in my Claude Code plugin always come out with backslashes? I've been coding on that assumption.**

The assumption is wrong for most cases. When Claude Code substitutes plugin path variables (`${CLAUDE_PLUGIN_ROOT}`, `${CLAUDE_PLUGIN_DATA}` and `${CLAUDE_PROJECT_DIR}`) on Windows, the result mostly uses forward slashes, in the form `C:/Users/you/...`.

Two kinds of hook are exceptions and keep the native backslashes: an exec-form hook, and a hook that runs through PowerShell. The second case can apply without you choosing it, because PowerShell is the default shell on Windows machines where Git Bash isn't installed.